**A colleague just shared a deck with me, and separately I've got a pile of notes that need to go into our existing team presentation. Is the Google Slides plugin for Claude meant for that kind of thing?**

Yes, both jobs match the uses that the plugin's Claude marketplace listing describes. According to that listing, the Google Slides plugin is useful for reviewing slides that someone shared with you and for turning notes into slides in an existing deck. It names two more situations: refreshing a presentation that has gone out of date, and tightening a deck's narrative before a meeting.